Enterprise Frontier Safeguards (EFS) brings an ordering constraint for companies that offer it to their customers. Don't open Anthropic's Verification Portal from your internal organization yet, and don't switch to that organization inside the portal. Either action can block the link for as long as the internal organization isn't linked to the organization that serves your customers.